Counting the members in a channel, the replies to a thread or the reactions to a post makes a poor evaluation question for an MCP server. All three counts depend on dynamic "current state", so the correct answer can change over time. Questions have to be designed so their answers stay the same, and these counts are the examples of what to avoid. The requirement is stated under "Stability" in the MCP Server Evaluation Guide, which belongs to Anthropic's mcp-builder skill in the anthropics/skills repository.